Zero data retention (ZDR) eligibility does not extend to Claude Managed Agents, which is in beta. The single exception is self-hosted Managed Agents under Legacy ZDR. A Managed Agents session is a stateful resource, and its transcript stays stored until you delete it, so removing a transcript takes a deletion on your part.